Month end is approaching, and Yuki, the only clerk at a small translation agency, has a pile of chores in freee: staff expense claims, a price quote for a new client, and hours to log against projects. She would like to know whether those everyday jobs fall within what Claude's freee add-on addresses.

The description of freee-api-skill, the skill included in the official freee plugin on the Claude plugin marketplace, names specific freee tasks. Among them are expense reimbursement, transaction registration, attendance time-clocking, pay slips, quotations, trial balances, journal entries, employee management, man-hour registration and sales management.

Yuki's three chores match expense reimbursement, quotations and man-hour registration. The skill supplies detailed API references and usage guides and works with freee-mcp and freee-sign-mcp. She can add the plugin with "Add to Claude" at https://claude.com/marketplace/plugins/freee.